**Getting transcripts of members' Claude Science sessions**

Read-only transcripts of what members did in Claude Science, plus a record of settings changes, are available to an organization that meets two conditions: it is on an Enterprise plan, and it has enabled the Compliance API. The coverage is a beta, and it has gaps, since some sessions go uncaptured, including those in organizations that have HIPAA compliance turned on. The standalone desktop app closed for Enterprise on January 8, 2027 (December 16, 2026 for other plans).